**Q: Wildcards in srt filesystem paths on a Mac: what's supported?**

On macOS, Anthropic Sandbox Runtime (srt) accepts git-style glob patterns, much like `.gitignore`. A single `*` matches any characters other than `/`, so `*.ts` matches `foo.ts` but not `foo/bar.ts`. A double `**` also crosses `/`, so `src/**/*.ts` matches every `.ts` file in `src/`. A `?` stands for one character other than `/`, so `file?.txt` matches `file1.txt`. Brackets such as `[abc]` match any one character from the set, and `file[0-9].txt` matches `file3.txt`. This entry allows writes to `.ts` files in `src/` and its subdirectories:

```json
{
  "filesystem": {
    "allowWrite": ["src/**/*.ts"]
  }
}
```